**Giving a Claude Code subagent the conversation so far**

Some tasks in Claude Code rely on what has already been said in the session. For those, the right tool is a fork of the conversation, which passes the full discussion to the subagent. A skill frontmatter setting with a similar name does something different: it launches a subagent that receives the skill's content and none of the earlier exchange. That setting, the one to avoid for history-dependent work, is `context: fork`.